A first request for `org_security_control_attestation_updated` activities returns nothing: what now? Begin by checking that the organization has Security posture activities at all. Next, have someone attest to a security control, then repeat the request after a while. Anthropic's Compliance API Activity Feed does not contain changes from before it started recording these activities for the organization, and it gains entries only once an attestation is made or changed. Until then, an empty `data` array is a valid result.